A furniture retailer's catalog-tagging job sends bursts of Claude API calls, and its developer has scattered sleep calls through the code so the job leaves room for the customer chat service. A ceiling set on the platform side is available: a workspace rate limit. Workspaces divide an organization's API usage, and each one can be held to a number of requests per minute, input tokens per minute, or output tokens per minute.

With the tagging job in its own workspace, the developer opens the Rate limits page in the Claude Console at `platform.claude.com/spending/rate-limits`, chooses that workspace from the **Workspace** dropdown menu, and clicks **Edit** next to the model the job uses. Input tokens per minute is a natural choice for a job that sends long product descriptions. The limit can hold the job below the organization's limits but cannot lift it above them.